**Q: What are the steps to hand Claude an ongoing job in a channel? I assume telling it once in chat is the final setup.**

Telling it in chat is the start, but there's a further step. With Claude Tag, first document your standard process. Give that to Claude in the channel with automatic replies on (the setting that lets it respond without an @-mention). Claude saves the job to the channel's notes and gets sharper as it runs. When the job is working the way you want, open the Configure link and add it to the channel's instructions. That last move matters because instructions outrank memory.